# The Deck Check Report in Anthropic's ib-check-deck Skill

Anthropic's GitHub repository anthropics/financial-services contains a Pitch Agent plugin, and one of that plugin's skills is called ib-check-deck. Among the skill's files is a reference document, `references/report-format.md`, that does two jobs. It lays out a Markdown template for a "Deck Check Report," the write-up of problems found in a presentation, and it defines a severity classification with three levels for sorting those problems.

The three levels differ in how urgent the fix is. Critical issues must be fixed before client delivery. Important issues should be fixed. Minor issues are polish items.

That scale shapes the report itself. The template opens with the title "Deck Check Report: [Presentation Name]" and then moves through five sections in a fixed order: Summary, Critical Issues, Important Issues, Minor Issues and Final Checklist. The three middle sections match the three severity levels, from most to least serious.

At the top, the Summary gives a reader the overall count of issues and then a count for each level, with a short parenthetical describing what each level covers:

```markdown
# Deck Check Report: [Presentation Name]

## Summary
- Total issues: X
- Critical: X (number mismatches, factual errors)
- Important: X (narrative-data alignment, language)
- Minor: X (formatting)
```

Each `X` is a placeholder for a number, and `[Presentation Name]` is replaced with the name of the deck under review.